**What the ways of deleting a Claude project share**

Whether you are browsing your list of projects in Claude or working inside one classic project, removal follows the same pattern: open the "..." menu, select the delete option, and confirm in a pop-up. That confirmation is the "Yes, delete" button, and it is required on both the "Projects" page and the project's own page. Neither route can be undone, so the project's chats, files, and instructions are gone for good. An archived project shows the option only once unarchived.